**A second client built just to change one relay address**

A wedding-planning site running on Bun sends its Claude calls through one proxy, except for the seating-chart feature, which the developer is testing through another. As a workaround she maintains two nearly identical client objects.

One is enough. The Anthropic TypeScript SDK accepts `fetchOptions`, an object of custom settings for the `fetch` function, in two places: when the client is created and when a request is made. If both are present, the request-specific options override the client's.

```typescript
const client = new Anthropic({
  fetchOptions: { proxy: "http://localhost:8888" }
});

const message = await client.messages.create(
  {
    max_tokens: 1024,
    messages: [{ role: "user", content: "Suggest a seating plan." }],
    model: "claude-opus-5-6"
  },
  { fetchOptions: { proxy: "http://localhost:9999" } }
);
```

This call uses port 9999, while calls without their own `fetchOptions` keep the client's setting. The `proxy` key is Bun's; proxy options differ on Node.js and Deno.